While reviewing a colleague's handler for Claude API notifications, Tomasz finds one shortcut used everywhere: whatever the event, the code grabs `data["id"]` to learn which session or agent is involved. It works, and he wonders whether to approve it.

He should ask for a change. In the event data of the Claude API's beta webhooks, `id` holds the ID of the resource named by the prefix of the data's `type`, so a session's ID for `session.idled` and an agent's ID for `agent.archived`. That field is deprecated. The replacement is the field named for the event's resource, such as `session_id` on a session event or `agent_id` on an agent event. In plain Python:

```python
data = payload["data"]
if data["type"].startswith("session."):
    resource_id = data["session_id"]
elif data["type"].startswith("agent."):
    resource_id = data["agent_id"]
```

The top-level `id` of the payload, which identifies the event, is not deprecated.